Support agents at a language-dubbing marketplace see a short explanation whenever Anthropic has limited one of their customers. The screen looks each value up in a fixed dictionary, and the developer wants defaults so an unfamiliar word never renders as a blank.

The data comes from `enforcement_actions`, the list of open restrictions and bans on a user profile, which is the Claude API's record for an end customer. Anthropic can add values to the fields of each entry, and Claude Platform defines how to read one you don't recognize:

| Field | Treat an unknown value as |
| --- | --- |
| `enforcement_actions[].type` | `restriction` |
| `enforcement_actions[].reason` | `unspecified` |
| `enforcement_actions[].action` | `null` |

An entry with a new kind, cause, and remedy would thus display as a restriction for an unspecified reason, with no clearing step to show the customer.